Before sharing HTTP logs from the Anthropic TypeScript SDK, consider what they can contain. The SDK redacts certain authentication-related headers, `x-api-key` and `authorization` among them, yet request and response bodies might still expose sensitive data. Most bodies are logged. The exceptions are file uploads and downloads, error responses that get retried, and streamed responses, where only an event that the SDK can't parse is logged. This logging of requests and responses happens at the `'debug'` level:

```typescript
const client = new Anthropic({ logLevel: "debug" });
```